**How the extension reaches the browser**

An IT support technician at a small architecture firm is asked by a colleague to look over an add-on before it is installed. The colleague wants Claude to operate Brave Browser, and the technician's first question is a mechanical one: by what route does the add-on send commands to the browser?

The add-on is the Brave (AppleScript) extension for Claude, and its marketplace listing answers in one sentence: "It uses Brave's AppleScript API to control the browser programmatically." The extension's name reflects this mechanism. An API is an interface through which one program gives instructions to another, so the extension controls Brave Browser through code that calls Brave's AppleScript interface. That is how it enables tab management, navigation, page content reading and browser automation for Claude. The technician can note "Brave's AppleScript API" as the control method.